**Q: `/login` fails with `Gateway login would go through proxy <proxy>, which is not on a private network`. Are proxies banned for Claude Code gateway sign-in?**

Some are allowed. This error appears when an `HTTPS_PROXY` or `HTTP_PROXY` variable applies to the Claude apps gateway host and the proxy's own hostname resolves to a public address. A proxy that resolves only to private addresses doesn't trigger it.

You have two ways out. Add the gateway host to `NO_PROXY` on the developer's machine so Claude Code connects directly; the error message gives the exact entry to add. Alternatively, switch to a proxy whose hostname resolves to private addresses.